**Q: Quick check: if my company gets Claude Enterprise through AWS Marketplace, one seat covers chat as well as Claude Code, yes?**

Yes, and it covers Claude Cowork too. Claude Enterprise in AWS Marketplace lets companies give employees Chat, Claude Cowork and Claude Code in a single seat, and it comes with enterprise admin controls.

Anthropic lists it among the ways to build with Claude and AWS, where many companies choose according to whether developers building products or employees doing everyday work will use Claude. Claude Enterprise in AWS Marketplace is one of the options for employees, along with Claude Desktop on Amazon Bedrock.